Two people share the task of letting a laundromat booking app's GitHub Actions jobs call the Claude API with short-lived credentials. Dev edits the repository, Ines administers the company's Anthropic organization, and they want to split the work into two tickets.

Workload Identity Federation (WIF) divides along that line, and both halves are needed.

**Dev's ticket, in GitHub:** grant the workflow the `id-token: write` permission, then add a step that fetches the run's OIDC token (GitHub's signed identity token) and writes it to a file such as `/tmp/gha-jwt`.

**Ines's ticket, in Anthropic:** create three resources.

- A federation issuer, registering `https://token.actions.githubusercontent.com`.
- A service account, which the rule names as its target.
- A federation rule, which matches the token's claims to decide which runs can authenticate.

With both tickets closed, the workflow can exchange GitHub's token for a short-lived Anthropic access token and use that to call the Claude API.